A platform engineer at an online retailer is setting up a catalog-cleanup agent to run its tools on the company's cluster. She expects to tell Anthropic how many machines she has and which network rules apply, and keeps hunting for where to enter them.

No such settings exist. In Claude Managed Agents, a self-hosted environment is one where tool execution happens on infrastructure you control, and its whole config is `{"type": "self_hosted"}`. With the Python SDK:

```python
import anthropic

client = anthropic.Anthropic()

environment = client.beta.environments.create(
    name="self-hosted", config={"type": "self_hosted"}
)
```

The call sits in the SDK's `beta` namespace and yields an `env_...` ID. The config has no pool, capacity or networking sub-fields because those are hers to control, so sizing and network rules belong in her own cluster setup.